**Branching a Python agent conversation and keeping the new ID**

To branch an existing conversation into a new session from Python with the Claude Agent SDK, two options are needed: one naming the session to copy and one asking for a copy. They are `resume` and `fork_session=True`. Store `message.session_id` from the `ResultMessage`, since that value identifies the branch and differs from the original ID.

```python
from claude_agent_sdk import query, ClaudeAgentOptions, ResultMessage


async def branch(session_id):
    forked_id = None
    options = ClaudeAgentOptions(resume=session_id, fork_session=True, max_turns=5)
    try:
        async for message in query(prompt="Outline an OAuth2 approach", options=options):
            if isinstance(message, ResultMessage):
                forked_id = message.session_id
                if message.subtype == "success":
                    print(message.result)
    except Exception as error:
        print(f"Session ended with an error: {error}")
    return forked_id
```